Marguerite is an Owner of her insurer's Claude organization. The data team has just sent her a URL for the NAIC data source that it hosts, and six actuaries want Claude to read past filings from it.

A data source that an organization runs as its own remote MCP server is added to Claude as a custom connector. The setup has two parts. Marguerite does hers once: she goes to Organization settings > Connectors, chooses Add > Custom > Web, and enters the server URL. Each actuary then does the second part individually, by connecting the server from their own connectors and turning it on from the + menu in the conversation where they want to use it. An actuary needs both of those steps, even after Marguerite has added the server for the organization.